**Q: My chat app rewrites older turns before resending the conversation, and Claude Fable 5.1 never gave our account an error for it. Am I safe doing the same on Claude Fable 5.2?**

No, don't count on it. Claude Fable 5.1 introduced the rule that editing earlier turns invalidates thinking blocks (the blocks holding the model's reasoning), but edited history there might or might not get a 400. On Claude Fable 5.2 (`claude-fable-5-2`), that history-editing check is enforced for every account, which is one of its breaking changes on the Claude API.

There is an account restriction too. Thinking blocks from Claude Fable 5.2 work only in the account that produced them or in one linked to it, so check this if you replay stored conversations through a different account.